**Translating "Anthropic's newest slide Skill" into JSON**

A requirement such as "use the most recently published release of the presentation Skill that Anthropic manages" maps onto three fields in a Claude Messages API request. Anthropic's management of the Skill is expressed by `type`, the PowerPoint format by `skill_id`, and the most recent publication by `version`. In the Python SDK, the resulting Agent Skill entry goes into the `skills` list of `container`:

```python
container={
    "skills": [{"type": "anthropic", "skill_id": "pptx", "version": "latest"}]
}
```